Explaining why some firms win market share while others lose it is one of three tasks that go beyond profiling individual companies in an industry report. The analysis also identifies whether rivals compete on price, product, service or distribution, and weighs the risk of disruption by adjacent players or new entrants. Anthropic groups these under Competitive Dynamics in Step 3 of sector-overview, a market-researcher skill in the anthropics/financial-services GitHub repository.